Refusals are rare in a pest control advice app built on Claude Sonnet 5.5, so its developer wrote the main request path without planning for them. When one does arrive, the app resends the cached conversation to another Claude model and pays the cache write price, with nothing available to lower that cost.

The missing piece is fallback credit, which is in beta on Claude Platform and uses the beta header `fallback-credit-2026-07-01`. A refusal has a credit token only when the request that was refused had the beta. That token is what a retry redeems to have the previously cached tokens billed as cache reads on the second model. Adding the header after the refusal can't produce a token for it. The developer therefore sends `fallback-credit-2026-07-01` on every request that might be refused, including ordinary first attempts. Fallback credit has no charge of its own.